`if status == 404: mark_removed()` sits in a drone-survey company's cleanup job. It runs whenever a workspace removal ends without a 200: the job looks the workspace up and counts "not found" as success. For Claude Enterprise projects in the new projects experience, that shortcut is too generous.

The Compliance API's Get project details can answer in three ways after such a Delete project call. If it returns the project, the project is not deleted yet. A 404 usually means the project is gone, but only when a read such as List projects returned that project just before the delete. A 403, or any other 404, does not show whether the project is gone.

The fix is to read the project right before deleting and record that it appeared. Without that record, the job should label a 404 as unknown. A 200 from Delete project itself means the project is gone.